**Long drafts while a customer is on the line**

Agents in a telecom call center press a button to have Claude draft a multi-paragraph troubleshooting script during live calls. The drafts are good, but agents sit in silence while the text is still being written. The business would pay more per request to shorten that silence.

Fast mode on Claude Platform makes this trade. It delivers up to 2.5 times more output tokens per second, and it is charged at premium pricing. Two conditions matter. It works on supported models only, so the developer must confirm that the call center's model is one of them. And the figure is an upper bound on output speed ("up to"), measured in output tokens per second. Since the complaint here is about how quickly a long draft gets written, output speed is the right quantity to improve.